"Tool use" is a module of the Claude Academy course "Claude with Amazon Bedrock". Following an introductory lesson, it covers tool functions, JSON Schema for tools, handling tool use responses, running tool functions, sending tool results, multi-turn conversations with tools, adding multiple tools, batch tool use, structured data with tools, flexible tool extraction and the text editor tool. It ends with a quiz on tool use.